Getting a replacement token to the API through the beta Anthropic Terraform provider involves an edit to a second argument. Secrets on a vault credential travel through write-only arguments, which Terraform never records in state or plans, and each of them comes paired with a version argument. A change to that version argument is what pushes the new value out. Its name ends in `_wo_version`, so a rotated `token_wo` calls for a changed `token_wo_version`.